**We're on sales-assisted Claude Enterprise and hit our spend limit. I assume I need to top up credits somewhere?**

There are no credits to top up on a sales-assisted Enterprise plan, since usage is metered and added to a monthly invoice instead of drawn from a balance. When a spend limit stops usage, you have two paths. An Owner, a Primary Owner, or a custom role with the Billing permission set to "Can manage" can raise the limit, which is configured in Organization settings > Usage. If nobody raises it, usage resumes at the start of the next billing period. Take any questions to your organization's account manager.